A museum's audio-guide scripts are drafted by Claude, and the developer keeps whichever tweak "feels cheaper and still reads fine." Twice he has reverted a change a week later.

If the app has an eval that scores quality, an eval-driven cost-reduction search replaces that gut check with three adoption gates, registered before round 1. The goal is lower cost at equal-or-better quality, and a candidate replaces the incumbent (the current configuration) only when all three pass:

1. **Quality band:** the score on held-out cases lands within a named band of the incumbent's score.
2. **Cost margin:** the candidate is strictly cheaper beyond a registered margin, at the stated pricing basis.
3. **Mechanism:** the predicted cause of the saving appears in the measurements.

Two passes out of three is a rejection. A shorter script prompt that keeps quality and cuts the bill for an unexplained reason stays out.